A warehouse-software team is building a report of which approval rule governed each agent action since launch. Recent records name the rule, but the oldest ones leave that column blank.

Claude Managed Agents names the governing permission policy in the `evaluation` object on tool-use events. Events recorded before that field existed have no `evaluation`, and the policy is read from the top-level `evaluated_permission`, the outcome of the permission check:

| `evaluated_permission` on an older event | Read the policy as |
|---|---|
| `"allow"` | `always_allow` |
| `"ask"` | `always_ask` |

The report's import job can use `evaluation.type` when it is present and apply this mapping to the older events. A missing `evaluation` has one other cause to keep apart: when the agent names a tool that is not enabled in the session, the server denies it without evaluating any policy, giving `"deny"` and no `evaluation`.